**`organization_not_eligible` error**

`organization_not_eligible` is an error code, returned with HTTP status 400, in the Claude API's beta Organization API. It means that the feature isn't offered to the organization making the request. The error's `message` either names the kind of organization or, when it names none, says to contact your Anthropic account team.

```
details: BetaOrganizationNotEligibleErrorDetails
  error_code: "organization_not_eligible"
```